# Change ticket: giving the SPIRE discovery provider a new hostname

**Summary.** The SPIRE OIDC Discovery Provider, which publishes the discovery document and the JSON Web Key Set (JWKS) that Anthropic fetches to validate JWT-SVIDs for Claude API access, moves to `oidc-discovery.prod.example.com`. The federation issuer uses `discovery` mode. A JWT-SVID is the signed token that SPIRE issues to a workload.

**Must change together**

1. *SPIRE Server.* `jwt_issuer` is stamped into every JWT-SVID as the `iss` claim, so it takes the provider's new public URL.

   ```text
   server {
       trust_domain = "prod.example.com"
       jwt_issuer   = "https://oidc-discovery.prod.example.com"
       # ...
   }
   ```

2. *Discovery provider.* `domains` determines the host that serves the discovery document and JWKS, and it has to list the hostname found in `jwt_issuer`.

   ```text
   domains = ["oidc-discovery.prod.example.com"]

   acme {
       email        = "platform@example.com"
       tos_accepted = true
   }
   ```

3. *TLS.* Both documents are served over HTTPS. The `acme` block above uses the provider's built-in ACME support to terminate TLS. A load balancer that terminates TLS in front of the provider is the alternative.

4. *Anthropic.* Validation starts by matching `iss` against a registered federation issuer, so the URL registered with Anthropic must equal the new `jwt_issuer` value.

**Does not change**

`trust_domain` stays `prod.example.com`. It scopes the `sub` claim, which holds the workload's SPIFFE ID, while the issuer URL tells Anthropic where to fetch signing keys. The two are independent, and Anthropic does not require them to share a hostname, so workloads keep their SPIFFE IDs through this move.